The quickest task completion and the highest price per task came from the same model in a 32-setting agent test published November 2, 2026 in the Claude latency optimization cookbook. Its twelve settings cost roughly $0.056–$0.080 per task, finished in 2.3–3.7s at the median and 5.1–7.1s at the 90th percentile, and never fell under the 95% bar, scoring 96.9% at the lowest. The test's single 100.0% score came at high effort with neither prefetch nor bigger pages enabled. The model was Opus 5.5 with fast mode turned on.